After a week of experiments, the developer of a plumbing dispatch assistant is discouraged: nearly every cost-cutting idea she tried on her Claude API app was rejected, and she suspects she did something wrong.

That outcome is expected, since most levers do not fit any given workload. In the worked example of Anthropic's cost-optimization cookbook, most did not earn a place. The tool schemas were too small for tool search, whose search step is overhead under roughly 10K schema tokens. The loops were too short for context editing or compaction, which handle bulky results piling up over a long loop. There was no numeric work for code execution. The levers that came closest on cost each gave back a correct answer.

Profiling where the workload's cost sits comes first so that optimization is not blind. Her profile would show which levers match the assistant's spend.